A theater company's lighting-cue drafting tool runs on Claude Models on Google Cloud (Anthropic managed). Its encryption key was disabled during a rehearsal week, and the two engineers who look after keys heard nothing. The notice turned up later in the mailbox of the founder, who had set up the organization.

That routing is expected. The key is a customer-managed key (CMEK), which the customer holds in its own key management service and Anthropic uses to encrypt data. When one is revoked or disabled, Anthropic usually emails the members who can manage encryption keys. On Claude Models on Google Cloud (Anthropic managed) and on Claude Platform on AWS, it usually emails the person who completed the organization's setup instead.

The team should know who that person is and arrange for the message to be passed on. The fix is re-enabling the key or restoring Anthropic's access.